Field rules and a list of unsupported features both come with message threads on the Claude API, the feature through which later calls upload only their new messages. Part of the request stays fixed under a thread, and some features don't work with one. Every latency lever running next to a thread needs two checks, one against the field rules and one against the unsupported features, before the combination is treated as workable.